The effort-too-high error in the Claude API is a 400 `invalid_request_error` with this text:

```text
output_config.effort '{level}' is not supported when thinking is disabled on this model. Use effort 'high' or below, or enable thinking.
```

It appears on Claude Opus 5, Claude Sonnet 5.5 and Claude Haiku 5.5 when `{level}` is `xhigh` or `max` and thinking is off. One fix lowers effort to `high` and leaves thinking off. The other turns on adaptive thinking, by omitting `thinking` or sending `{"type": "adaptive"}`.